**Invalid `forceLoginOrgUUID` values in a managed source**

`forceLoginOrgUUID`, Claude Code's organization restriction for logins, expects a string or an array of strings. If a managed source sets it to an empty array, or to any other type of value, users who sign in with an Anthropic account can neither start Claude Code nor finish a login. The message they get names `forceLoginOrgUUID` and directs them to their administrator. A `policyHelper` that outputs a wrongly typed value is handled differently: the helper's run fails instead.